# Design note: winding down a plugin and a connector in the Claude directory

**Context.** Our team has one plugin and one connector published in the Claude directory and is considering retiring both. This note records how we will decide and which controls apply.

**Evidence.** The plugin's page in the developer portal has a **Usage** tab, so a teammate who can submit to the directory, and therefore has portal access, will gather the numbers. The tab reports how many accounts install and use the plugin, the version they are on, and whether the plugin loads and its MCP servers answer without errors. We will choose the longest available period, 90 days, and export it as CSV. Figures are computed once daily in UTC, so the note will cite the data-through date shown on the tab. A **Preview** label would mean the numbers are samples and that no usage has been recorded yet.

**Option A: narrow the plugin's listing.** The plugin's **Settings** tab controls which surfaces it is listed on. That tab also holds the contact email, which we will update if ownership moves, and our answer on whether the plugin collects or transmits user data.

**Option B: delist the plugin.** **Delist plugin** is available from the plugin's menu or its **Settings** tab. Should we change course, **Relist plugin** on the **Settings** tab asks the directory to restore the listing.

**Connector.** Its removal happens by email instead of through the portal: we write to `mcp-review@anthropic.com`.